**A working day in Claude Code, seen from the prompt cache**

This illustrative timeline follows one developer on a subscription and applies the cache rules in Lydia Hallie's August 14, 2026 article "Maximizing the value of your Claude Code sessions". The prompt cache is the saved server state that spares the model from prefilling, or recomputing, the conversation so far.

**Morning.** Turns arrive steadily, and each one resets the expiry clock. On a subscription the cache lasts an hour; on an API key it would last five minutes, or an hour with `ENABLE_PROMPT_CACHING_1H=1`.

**Late morning.** The last few turns went in a direction the developer wants to drop. Using `/rewind` to just before them costs nothing, because only the end is cut and the earlier part stays cached. Running `/compact` would have rewritten the whole conversation, which always costs something.

**Midday.** The developer types `/effort` to change how much the model thinks, and Claude Code asks for confirmation. Effort level is part of the cache key, so accepting means a full-price prefill of the conversation. The same prompt appears for `/model`, since every model has its own cache, and opusplan incurs this cost whenever plan mode is entered or left.

**After a two-hour break.** The cache has expired, and the next turn prefills everything again.

**Afternoon.** A recurring check calls for `/loop`. A loop fires as a full turn in the session where it was set up and carries that whole conversation each time, with a cache miss on top if over an hour has passed since the last turn. Following Hallie's advice, the developer starts it from a fresh session in another terminal.

**Next morning.** Resuming the old session almost always means a full prefill: the cache is usually gone, and the system prompt is rebuilt at launch anyway.